The extension framework in SEP-2133 (created 2025-01-21) is purely additive to the core Model Context Protocol (MCP). It establishes how optional capabilities beyond the core are defined and governed, and because it only adds, the framework raises no backwards compatibility concerns with the core specification. One limit applies: individual extensions built within the framework may still have backwards compatibility concerns of their own. SEP-2133 holds Final status as a record of the accepted design, and the current MCP specification is the authority on requirements.